Before each production command, an engineer at a bike-rental company types a row of `unset` lines, because her shell startup file exports a personal API key and a test host that would otherwise take over.

From version 2.17.0 of the Anthropic CLI (`ant`), passing `--profile <name>` does that job. A profile is a stored login, and the flag makes the request ignore `ANTHROPIC_API_KEY`, `ANTHROPIC_AUTH_TOKEN` and `ANTHROPIC_BASE_URL`. If the named profile doesn't exist or isn't logged in, the request fails rather than using her personal key, unless `--api-key-stdin` or `--auth-token-stdin` passes a credential.

Two limits apply. Naming the profile with the `ANTHROPIC_PROFILE` environment variable is weaker, since the three variables still win in that case. And `ant beta:worker` ignores `--profile`, so the flag does not neutralize her exported values for that command.